The ground-truth origin tag records who or what produced the expected answers in an eval. It takes one of three forms: human-written, human-verified, or a model's outputs. The third form is incomplete without the name of the model that generated them. When building or auditing an eval for a Claude API application, ask where the ground truth came from and store the answer as this tag.